To restore missing **Chat** and **Cowork** choices in Claude's message box, one quick check is whether the current conversation is incognito. Claude Cowork, which handles multi-step tasks such as reading files and creating documents, is unavailable there, so the two choices are not displayed. This applies to legacy accounts that ordinarily list Chat and Cowork separately. If incognito was the cause, the options reappear once the user switches incognito off.